Whether a Tres Finance commit (an on-chain data collection run) gathers transactions or only balances depends on one Boolean GraphQL parameter of the `triggerCommit` mutation, `balancesOnly`:

| User choice | `balancesOnly` |
|---|---|
| Full data collection | `false` |
| Balances only | `true` |

To set it, Claude is instructed to put the question "What do you want to collect?" to the user, through the `AskUserQuestion` tool when that tool is available and as plain text when it is not. The question and the mapping make up Step 2 of the tres-data-collection-commit skill in the TRES Finance plugin for Claude Code.